The connectors directory is a catalog maintained by Anthropic that lists connectors, the links that let Claude reach outside tools. Users can search it and filter it by category or by type. Both kinds of connectors appear in it: web connectors for cloud services and applications such as Gmail, Notion and Stripe, and desktop extensions, which are local tools that run on a computer through the Claude Desktop app.